**Why a downgrade passes without a failure**

A harness sends Claude Fable 5.1 `thinking` blocks to Claude Fable 5, which cannot read them, and no exception appears. As of 2026-09-03 the Claude API leaves such blocks out of the call, with no rejection. Nothing can turn that drop into an error, since the model check that decides readability lacks an error option. The loud setting that does exist, `prefix_mismatch_behavior` at `"error"`, targets edits to the conversation history and not changes of model.